`com.anthropic` is the group ID of both artifacts that a Java project declares to call Claude in Amazon Bedrock on the `bedrock-mantle` endpoint. The artifacts are `anthropic-java` and `anthropic-java-bedrock`, each at version 3.27.0, and the project needs the two together. A Gradle build lists them this way:

```kotlin
implementation("com.anthropic:anthropic-java:3.27.0")
implementation("com.anthropic:anthropic-java-bedrock:3.27.0")
```